The two Bedrock platforms, Amazon Bedrock and Amazon Bedrock (bedrock-runtime), differ by five models in their support for classifier refusals (Messages API responses with `stop_reason` set to `refusal` after a safety check declines a request). Four of the five belong to bedrock-runtime alone: Claude Fable 5.2, Claude Mythos 5.2, Claude Opus 5.6 and Claude Sonnet 5.6. The fifth, Claude Mythos 5, goes the other way and is listed for Amazon Bedrock but not for bedrock-runtime. Seven other models appear on both lists.